A pod for Claude Code's self-hosted Agent Proxy that shows `ContainerCreating` right after you apply the example Kubernetes manifests is behaving as expected: it is waiting for the Secret that holds the Agent Proxy key. Before you supply the key, limit what the pod can reach and what can reach it, such as by applying a NetworkPolicy. Only when that limit is in place should you create the missing Secret, which must be named `agent-proxy-key` and placed in the `agent-proxy` namespace.